A teacher named Mateo writes a script at home that turns his lesson notes into quiz questions with Claude. He has been pasting a secret into the top of the file and deleting it before each commit, and he wants to stop.

For work on your own computer with a Claude Console account, the Claude API method to choose is CLI sign-in, done with the `ant` command-line tool. After installing `ant`, Mateo runs:

```bash
ant auth login
```

The sign-in acts as Mateo himself, so the API sees his requests as coming from him. It is scoped to a single workspace in his organization, the one he selects in the browser. The SDK finds the resulting access token on its own, which lets the pasted secret leave the file. If `ANTHROPIC_API_KEY` is still set, the SDK uses that variable and doesn't look for his CLI sign-in.